Someone opens claude.ai and edits which GitHub repositories a Claude Tag Bundle lets Claude write to or only read. That edit goes through even in an organization that has chosen to limit manual changes, because limiting them doesn't lock a Bundle's repository lists. The most recent change is the one that stands, whether it came from claude.ai or from the Claude Tag API, which is in beta and open only to Claude Enterprise organizations.